**Looking up past sessions and recordings in Zoom**

Fetching a past meeting instance, pulling the recordings of one session and reporting on a single occurrence all concern one particular instance of a Zoom meeting, and the Zoom REST API identifier for these three tasks is the UUID. Retrieving a scheduled meeting calls for the numeric Meeting ID instead. The Zoom Plugin for Claude gives this guidance in its API Architecture reference.